`key_file` is the setting to edit after you copy server settings into a file such as `check-gateway.yaml` for `cma-server check-gateway`, the MCP gateway test in self-hosted Claude Managed Agents. Set it to wherever the signing key sits on the machine running the command: `./agent-identity/signing-key.pem`, for instance, or `./compose/agent-identity/signing-key.pem` when the key's directory was moved into `compose`. The copy holds only the server's `mcp` and `agent_identity` sections, together with `limits.mcp_call_timeout` if the server sets that value.